An online shoe store's returns bot sends easy turns to an older Claude model and hard ones to Claude Fable 5.1. The team's preserved-thinking audit now lists findings around every handoff, and nobody knows which ones to file as bugs.

On the Claude API, a replayed `thinking` block faces two tests. The model check asks whether the current model can read the block. The prefix check then asks whether the conversation before it is unchanged.

Findings around a switch come in two shapes. In the first, the conversation reaches a model that cannot read the thinking, reported as `model_binding_mismatch`. That is a routing decision for the product owner. In the second, the switch makes the bot's code edit the history, for example by stripping blocks or rewriting `system`. That is a harness bug and an ordinary prefix break. A switch alone never fails the prefix check.